# How to map a Zoom Mail client's features to OAuth scopes

This procedure uses the endpoint-to-scope mapping in the granular scopes reference that ships with the Zoom plugin for Claude in Anthropic's knowledge-work-plugins repository. A granular scope is the permission name tied to a particular Zoom API endpoint. Each one below is also listed with an `:admin` variant.

1. **Show the mailbox.** Getting the mailbox profile uses `email:read:profile`, and listing the mailbox's history of events uses `email:read:history`.
2. **Display mail.** The message list comes from the endpoint scoped `email:read:list_msgs`. Opening one email uses `email:read:msg`, and fetching its attachment uses a separate scope, `email:read:attachment`.
3. **Support drafts.** Creating a draft uses `email:write:draft`, reopening one uses `email:read:draft`, and listing the draft folder uses `email:read:list_drafts`. Saving changes uses `email:update:draft`, and discarding a draft uses `email:delete:draft`.
4. **Send.** Two endpoints send mail, each with its own scope. Sending out a draft is mapped to `email:write:send_draft`, while sending out an email is mapped to `email:write:send_msg`.
5. **Manage messages.** Creating a new email uses `email:write:msg`, updating one uses `email:write:modify_msg`, and deleting one uses `email:delete:msg`.
6. **Add the vacation response.** The client reads this mailbox setting with `email:read:setting_vacation` and changes it with `email:update:setting_vacation`.

For a compose feature that creates a draft, edits it and then sends that draft, the three endpoints involved have these base scopes:

```
email:write:draft
email:update:draft
email:write:send_draft
```